**Q: In the Claude app I have to pick which skill to use before I send my request, correct?**

No, manual selection isn't needed. Skills, which Anthropic also calls Agent Skills, are folders of instructions, scripts, and resources that help Claude with specialized tasks. In Claude apps, Anthropic says Claude automatically invokes whichever skills are relevant based on the task you give it.

You can still see what it picked. The skills Claude uses show up in its chain of thought, the reasoning displayed as it works, so you can watch which ones come into play during the task.